**How does the support-desk example in single-agent-loop-kit score the agent? How big is the main eval?**

The main eval in Anthropic's single-agent-loop-kit support-desk example is `evals/golden.jsonl`, which holds nineteen end-to-end tasks. Grading looks at two things: what the agent did, and what it told the customer. End-to-end means the whole handling of a request is judged, rather than a single step such as the routing decision. Every task also names the customer who is signed in, using the `customer` field, so each of the nineteen scenarios at the fictional Tamberwick Home desk is tied to a specific signed-in customer.